`accountIndicatorsSettings` is the operation ID for getting indicators settings in the Zoom Revenue Accelerator API. It belongs to the Accounts tag and is called with this method and path:

```
GET /zra/settings/indicators
```

The Zoom plugin for Claude lists one other Accounts operation in `revenue-accelerator.md`. That is the older GET `/iq/settings/indicators`, with operation ID `accountSettingsIndicatorsDeprecated`, which is marked deprecated.